**Briefing: Ramp and Claude Code**

*Subject.* Ramp's use of Claude Code, Anthropic's agentic terminal coding tool, as reported in Anthropic's article "Optimize code performance quickly" of October 6, 2025.

*Scope.* The article says that Ramp uses Claude Code to accelerate delivery across hundreds of services.

*Reported results.* Three figures were given for Ramp:

- 1M+ lines of AI-suggested code in 30 days
- 80% reduction in incident triage time
- 50% weekly active usage across engineering teams

*Statement from the company.* Austin Ray, Senior Software Engineer at Ramp, said: "When we discovered Claude Code, our teams immediately recognized its potential and integrated it into our workflows."

*When Anthropic recommends the tool.* The Ramp example follows the article's guidance on choosing an optimization approach. That guidance favors Claude Code for performance issues that span multiple files, for those that require coordinated changes across services, and for those where automated testing is needed to verify improvements.

*Checking the gains.* Verification is a separate step from making the change. The article says that tools like Claude Code can generate benchmark tests, meaning tests that measure how code performs, so that improvements are measured objectively. Such tests help developers validate whether an optimization actually delivers the gains they expected from it.